`Authentication failed` is the message of the opaque `401` `authentication_error` that a failed Workload Identity Federation token exchange with the Claude API can return, for example when a SPIFFE workload presents its JWT-SVID. To learn why the exchange was refused, open the authentication history page in the Claude Console at `platform.claude.com/keys/workload-identity?tab=history`, which shows the deny reason.